Dalia belongs to two groups in her company's identity provider (IdP): one for backend engineers and one whose members are supposed to lose web access. Her admin notices she can still fetch web pages in Claude Code.

This follows from how the Claude apps gateway's `managed` block works. It defines role-based access policies keyed on IdP groups or email domain, and the gateway evaluates them in order. By default it selects the first match and merges that onto the `match: {}` catch-all base. Dalia's backend policy comes first, so she gets only that one, and the second policy's deny rules never apply.

To make both count, the admin sets the gateway to apply every matching policy by adding `policy_mode: layered` beside `policies`. That option requires Claude Code v2.1.316 or later on every gateway replica.